A chat request from Claude for M365 carries more than the user's message. Names and descriptions of enabled skills are part of each one, while a skill's instructions and Markdown files are added when Claude actually uses that skill. Users signed in with a Claude account also send, for each enabled plugin, its name, its description, and the names of its connectors and skills. An organization with Claude account sign-ins that wants both lists left out of requests can do it by turning skills off in its Claude settings.